**Making bypass mode reachable without turning it on**

To keep `bypassPermissions` (almost no prompts, meant for isolated containers and VMs only) selectable through `Shift+Tab` in the Claude Code CLI while leaving it inactive at launch, start with `--allow-dangerously-skip-permissions`:

```bash
claude --allow-dangerously-skip-permissions
```

Three other ways of starting also put the mode in the cycle: `--dangerously-skip-permissions`, `--permission-mode bypassPermissions`, and `permissions.defaultMode: "bypassPermissions"` when it sits in managed, user, or `--settings` settings. Without one of these four, pressing `Shift+Tab` never offers it.